# Comparing BigQuery calls by their risks

Before changing anything through the BigQuery REST API, it helps to know whether a call can be retried safely and whether it can be undone. An idempotent call is one that can be repeated without creating a duplicate. The following draws on the reference in the bigquery-api skill, which ships in the bigquery plugin of `anthropics/claude-tag-plugins`.

| Call | Property to remember |
|---|---|
| `jobs.insert` with `jobReference.jobId` | Idempotent: a retry with the same ID returns the existing job |
| `jobs.insert` without that ID | The idempotency guarantee does not apply |
| `jobs.query` | Not idempotent |
| `insertAll` | Not idempotent and not transactional |
| `DELETE` on a dataset, table, routine or model | Irreversible |
| `WRITE_TRUNCATE` write disposition | Irreversible |

**Streaming rows.** `insertAll` is reached at `POST /projects/{p}/datasets/{d}/tables/{t}/insertAll` and answers with per-row `insertErrors`. Each row may carry an `insertId`, which gives best-effort deduplication only:

```json
{"rows":[{"insertId":"dedupe-key","json":{"col":"val"}}]}
```

**Changing a schema.** New columns do not require deleting the table. A `PATCH /projects/{p}/datasets/{d}/tables/{t}` that sends a superset of the current schema adds them as a partial update.

**Routines, models and policies.** Within a dataset, `/routines` holds UDFs and stored procedures (`GET` and `POST`, with `GET`, `PUT` and `DELETE` on `/routines/{r}`). `/models` holds BQML models (`GET`, with `GET`, `PATCH` and `DELETE` on `/models/{m}`). Row-level security policies are listed with one call, `GET /projects/{p}/datasets/{d}/tables/{t}/rowAccessPolicies`.

**Irreversible calls.** For the deletes and for `WRITE_TRUNCATE`, the skill tells Claude to confirm the fully-qualified target first and to prefer a `dryRun` or a `SELECT` beforehand.